**Q: I assumed the intake part of Anthropic's Prior Authorization Review Skill only gathers paperwork and the clinical judgment comes later. Correct?**

No, the clinical assessment happens in that same first subskill, Intake & Assessment. In this skill from the anthropics/healthcare repository, Subskill 1 collects the request details (member, service, provider, clinical documents), extracts structured clinical data from the documentation, maps clinical evidence to policy criteria, and performs a medical necessity assessment. It ends by generating a recommendation of APPROVE, DENY or PEND.

The skill's README adds limits. In default mode the AI recommends APPROVE or PEND only and never DENY, with the decision logic configurable in `rubric.md`. Recommendations are drafts that require review and confirmation by appropriate professionals, and the payer organization remains fully responsible for final decisions.